# Troubleshooting: "I Expected Interceptors to Be a Finished MCP Feature"

**Symptom.** You read about validators and mutators in the Model Context Protocol (MCP) and went looking for an accepted primitive, a sidecar runtime, or a command-line tool for testing.

**Cause.** The charter of the MCP Interceptors Working Group, dated 2026-04-21, describes planned work. It sets out interceptors as a new primitive in two types: validators look at an operation and answer pass or fail, while mutators alter the context payload. SEP-1763 ("Interceptors"), the proposal that motivates the group, had Draft status in that charter, which means the primitive had not been accepted at the time.

**Progress recorded on 2026-04-21.**

| Work item | Status |
| - | - |
| SEP-1763: Interceptors | Draft |
| Reference implementation in Go SDK | In Progress |
| Reference implementation in C# SDK | In Progress |
| Sample interceptors (PII redaction, schema validation, audit logging) | In Progress |
| Common interceptor sidecar runtime | Ideating |
| CLI client for interceptor invocation and testing | Ideating |

The sidecar runtime and the CLI client were the least advanced of the implementation items, since both were still ideas.

**Where to look.**

1. The experimental extension lives on GitHub in `modelcontextprotocol/experimental-ext-interceptors`.
2. The motivation for the work is SEP-1763, issue 1763 in the `modelcontextprotocol/modelcontextprotocol` repository.
3. Technical discussion and proposal review take place in the group's working session, which is biweekly and lasts 60 minutes.

The statuses above are a snapshot from 2026-04-21 and may have moved since.